"Improve security" is too loose a condition to hand to a product team; the model to follow is "add audit logging to the admin panel's location lookup, owner: [eng lead], before launch." A conditions list of that kind, with owners and deadlines, is one of three handoffs after a Privacy Impact Assessment. Any policy inconsistency goes to the reg-gap-analysis skill, which tracks the update, and approval goes to the approver named in the config CLAUDE.md. These handoffs are defined in pia-generation, a skill in Anthropic's privacy-legal plugin (claude-for-legal repository).